Most developers can avoid writing their own loop that collects several tool calls from a Claude API response and packages the results into the next message. Hand-written handling earns its place when the application must control execution directly, such as grouping calls into its own batches, enforcing an order, or treating errors in its own way. For most other applications, the recommendation is the SDK component that does the handling and formatting automatically, the Tool Runner.